**The `depth` field in work queue statistics**

`depth` is a numeric field of the `BetaSelfHostedWorkQueueStats` object, which the Claude API's beta Get Queue Statistics endpoint (`GET /v1/environments/{environment_id}/work/stats`) returns. It gives the number of work items in the environment's queue that are waiting to be picked up. A `depth` of 0 means that no work item is waiting. Items that are being processed are reported in a different field, `pending`.